A web developer has spent months tuning permission rules in Claude Code: which files Claude may edit, which it may not read, and which sites it may fetch. Before enabling the sandbox, she starts copying them by hand into the sandbox configuration.

Claude Code already carries those permission rules from settings into the sandbox lists. `Edit` allow rules join `allowWrite` and `Edit` deny rules join `denyWrite`, both under `sandbox.filesystem`. `Read` deny rules join `denyRead`. `WebFetch(domain:...)` allow and deny rules join the domain lists of the sandbox `network` setting.

One limit applies on Linux and WSL2: a wildcard in an `Edit` rule other than a trailing `/**` doesn't work for sandboxed commands, and the **Config** tab of `/sandbox` warns about such rules. For those she adds each path, or the directory holding them, to `allowWrite` or `denyWrite`.